**Grade-level access for all students**

"Grade-level access for all students" is a check in the Rigor (R) bucket of Anthropic's k12-teacher-skills rubrics. It requires that no materials simplify below the standard's cognitive demand without a scaffold that preserves the core challenge. Access supports are additive, not reductive. The check applies across tiers in differentiated materials, so below-level materials include the full standard, including its hardest cases, with scaffolding and not a simplified version of the task.